It is tempting to put approval logic under the event that says the session is waiting, but the PHP streaming pattern for Claude Managed Agents (`$client->beta` namespace) places it elsewhere. On `session.status_idle` with stop reason `requires_action`, the `foreach` loop sends nothing and keeps streaming. The allow-or-deny confirmation goes out when the loop meets the `agent.tool_use` or `agent.mcp_tool_use` event whose `evaluatedPermission` is `'ask'`, and that event's `id` becomes the `toolUseID`.